**Q: We're piloting Claude Desktop on 3P (the third-party inference deployment) with Microsoft Foundry for one team, using a shared key. What do I need to install or set up on each laptop first?**

Nothing on the laptops themselves. The API-key approach in Claude Desktop on 3P requires no per-device preparation. You take the API key for your Microsoft Foundry resource and put it in the managed configuration under `inferenceFoundryApiKey`. That key is a long-lived secret shared by everyone who receives the managed profile, so this path gives you no per-user identity. It is the simplest way to start and suits a proof of concept or a single team, which matches your pilot.